**Where to check current MCP HTTP header requirements**

A developer confirming how HTTP headers must work today on the Streamable HTTP transport of the Model Context Protocol (MCP) should rely on the current MCP specification and its changelog. The accepted design is recorded in a separate proposal that does not track later protocol changes. That record is SEP-2243, "HTTP Header Standardization for Streamable HTTP Transport", a Standards Track proposal dated 2026-02-04 from the MCP Transports Working Group, which has reached Final status.